**Questions and answers: where alts-brief figures come from**

These answers describe the alts-brief skill in Anthropic's Claude for Financial Advisors plugin, which prepares briefs on clients' alternative investments.

*What does the skill expect from iCapital and CAIS?*
It describes iCapital as the alts platform book, covering positions, valuations, cash flow and iCapital-computed performance metrics. CAIS is described as the alts platform book for funds held through CAIS.

*What does Addepar add?*
Addepar puts publics and privates in one view and offers lookthrough into the underlying holdings of private funds. It supplies fund names with strategy and vintage-year classification, and it is the path for capital calls, cash coverage and reconciliation.

*What if Addepar's commitment or unfunded fields are blank?*
The skill warns that they may come back empty. Claude is to fill them from another alts platform that returns them, or else mark the cells. Reporting a zero would wrongly suggest that the household had no commitment.

*Is a blank field on one platform a disagreement with another platform's number?*
No. A platform that omitted a field or returned it empty is not set against the other's figure. The field comes from the one platform that returned it, and the brief attributes it, for example "vintage year per Addepar".

*How is a rounded net asset value (NAV) handled?*
Where NAVs agree only because one platform rounds, each is shown as its platform gave it and the unrounded one is used.

*Do exported files follow different rules?*
An export that the advisor hands over goes through the same four-case order for choosing figures, the same test for whether two positions are one fund, and the same as-of date comparison. The difference is the label: "per the Addepar export", for example, rather than a read. The platform's Sources entry still reports what its read returned.